# The old Compose folder is still wired to live data

A week after an upgrade, a brewery's developer finds the previous release's folder on the Docker host and assumes it belongs to a retired installation. The inventory agents now run from the new folder, so wiping the old one's leftovers with `docker compose down -v` looks harmless.

It would destroy the brewery's data. After a self-hosted Claude Managed Agents upgrade on Docker Compose, the old and new Compose directories control one and the same stack. The `-v` option deletes the database, and it does so from either directory.

Recovering from that mistake would depend on an encrypted backup and its private key, `cma-backup.agekey`, and a restore loses everything written after the backup was made. The developer leaves the command unrun. The old archive, images and settings are also meant to be kept for a rollback.